An editor at a small agency keeps telling junior writers that their drafts "don't sound right," and they keep asking what that means. He needs a vocabulary for the feedback. The reference file before-after-examples.md, part of Tribe AI's Brand Voice plugin for Claude Cowork, annotates its rewrites with one.

Each annotation uses two kinds of label. Voice attributes name qualities of the writing, such as Confident, Data-driven, Direct and Approachable. Tone settings are three scales rated from low to high: formality, energy and technical depth. In the file's fictional examples, a cold outreach email is marked high energy, medium formality and low technical depth, while an enterprise proposal executive summary is marked high formality, medium energy and high technical depth. Both are labeled Confident, Data-driven and Direct. The editor can name the attribute or setting that a draft misses in the same way.